**Q: Classifying requests and then building a separate pipeline for each type sounds like a lot more work than my single Claude prompt. What's the catch, and is it worth it?**

The catch is upfront complexity. A routing workflow requires you to define categories, write a categorization prompt, and build multiple specialized pipelines, each with its own workflow, prompts or tools.

That effort pays off with significantly better results than handling everything with a single generic approach. In a video script tool, one shared prompt for "programming" and "surfing" gives mediocre scripts, while separate prompts match each topic's natural style. The trade makes the most sense when your requests are distinctly different, need different processing, and you want to favor quality over simplicity.